`sshHostProgramsPreinstalled` is a beta Claude Desktop setting for third-party (3P) deployments that v18.19841.1 (2026-12-01) added. With it set, the app runs the programs that it would install on a Linux SSH host only from a root-owned folder that the administrator fills. The setting is applied by device management. Each release needs the hosts filled before devices update; devices that update first can't connect.